Two hundred lines of a Go spreadsheet assistant do nothing but translate: they rewrite the input schemas of an MCP (Model Context Protocol) server's tools for Claude, then reshape each result on the way back. Whenever the server changes a tool, the developer edits the translation again.

That layer should go. The Claude API Go SDK has an `mcp` package that turns an MCP server's tools into tools for its tool runner, the beta helper that automates the tool use loop, so schemas and results shouldn't be converted by hand. Install the package first:

```
go get github.com/anthropics/anthropic-sdk-go/v2/mcp
```

After that, `mcp.NewBetaTool(mcpTool, session)` converts one tool listed by an open MCP session into a runner tool. A different route exists if the spreadsheet tools later move to a remote MCP server that the API can reach: the MCP Connector is the feature for that case.